Setup token revocation is the step to take after setting up a Claude Enterprise MCP tunnel whose forward proxy inspects all connections. A setup token gives its holder the ability to add or revoke a certificate authority (CA) on the tunnel. A proxy that inspects everything can read that token and the connect token as well, and anyone who has both can impersonate `mcp-proxy`, the tunnel stack's own proxy.